**Auto-pause** is the setting that lets risk detection pause agents automatically in self-hosted Claude Managed Agents. Risk detection reviews recent agent sessions and reports risks, and automatic pause is turned on as a separate step. On the **Risk detection** page in the console, click **More actions**, turn on **Auto-pause**, and confirm.